**`COMPOSE_FILE` and `COMPOSE_PROJECT_NAME`**

`COMPOSE_FILE` lists the Compose files of a self-hosted Claude Managed Agents stack that uses extra ones. The list must be complete, so it includes `docker-compose.yml` and any `docker-compose.override.yml` along with the extras:

```bash
export COMPOSE_FILE=docker-compose.yml:docker-compose.egress.yml
```

`COMPOSE_PROJECT_NAME` carries the project name and needs exporting when the stack has a custom one. Set both, where they apply, in the terminal used for Docker Compose commands.